**New org on Claude Models on Google Cloud (Anthropic managed) is up, but I see none of our workspaces, uploaded files, or skills. Is a sync pending? Can I reuse our old API keys meanwhile?**

No sync is coming, and the keys don't transfer. When you move from an existing Anthropic organization, its API keys, workspaces, and Claude Console settings don't carry over. Recreate the workspaces and settings in the new organization. For access, grant IAM roles on the Google Cloud project instead of creating API keys.

Stored resources remain where they were created. Files, skills, batches, and Claude Managed Agents resources stay in the existing organization, so plan for any that your workloads depend on.